Someone who wants Claude to audit a Google Analytics 4 (GA4) property, verify its key events, explain a fall in traffic, judge paid traffic quality or summarize results can find skills for each of those jobs in one Claude marketplace plugin. Tracking fixes are part of the same package, and they reach key events, custom dimensions, data retention and the Google Ads link. The plugin that offers this is called Google Analytics Skills by PaidSync.ai.